The S&P Global plugin is a listing in the Claude Marketplace that adds financial data and analytics skills to Claude. Its skills cover three kinds of output: company tear sheets, industry transaction summaries and earnings call previews. The listing says that more skills are coming soon, beyond those three areas.